A video editor moved the place where Claude saves her files to a larger drive last spring, and now her administrator is copying her Claude Desktop on third-party (3P) data to a new computer. The default Claude files folder, `~/Claude/` (or `~/Documents/Claude/` on legacy installs), is no longer the current one. Before quitting the app on the old device, the administrator opens **Settings > Desktop app** and notes the folder under **Storage folder**. On versions before Claude Desktop 19.9903.0, it appears under **Cowork files** in **Settings > Cowork**.

He copies that folder to the same path on the new computer. He also copies the folder the app used before her change, because projects that already had a folder there keep using it.